`TextResourceContents`, defined in version 2026-07-28 of the Model Context Protocol (MCP) schema, holds the text of a resource. It requires `uri`, the URI of the resource, and `text`, a string with the text of the item. It optionally accepts `mimeType`, the MIME type of the resource if known, and `_meta`, a `MetaObject`. The interface declares no `type` field.

```ts
interface TextResourceContents {
  uri: string;
  mimeType?: string;
  _meta?: MetaObject;
  text: string;
}
```